**I'm new to raw video. I have a file full of YUV frames and want to play it into a Zoom Video SDK session on Windows. How do I pull out one particular frame?**

The Windows Send Raw Video example in the partner-built Zoom plugin (anthropics/knowledge-work-plugins) has a function for this, `LoadYUVFrame`. It opens the file with `std::ifstream` in `std::ios::binary` mode and seeks to the frame's index multiplied by the frame size. It then reads the Y (brightness) plane, the U plane and the V plane, in that order, and returns `file.good()`:

```cpp
std::ifstream file(filename, std::ios::binary);
if (!file.is_open()) return false;

size_t ySize = width * height;
size_t uvSize = ySize / 4;
size_t frameSize = ySize + uvSize * 2;

file.seekg(frameIndex * frameSize);

file.read(yBuffer, ySize);
file.read(uBuffer, uvSize);
file.read(vBuffer, uvSize);

return file.good();
```